Before recommending a new tool, a legal operations manager at a publisher has to tell her general counsel what areas of expertise come with it and how many there are. Anthropic's Legal Productivity Plugin, from the anthropics/knowledge-work-plugins repository, has six skills, each one covering a single area of legal work and stored in its own `SKILL.md` file. Their names are `contract-review`, `nda-triage`, `compliance`, `canned-responses`, `legal-risk-assessment` and `meeting-briefing`. Her summary can therefore list contract analysis, screening of non-disclosure agreements, privacy regulations, templated responses, risk classification and meeting preparation. The skills are separate from the plugin's slash commands, such as `/review-contract` and `/triage-nda`, which have their own files. She should also pass on the plugin's disclaimer: it assists with legal workflows but does not provide legal advice.